A chief financial officer at a retail chain signs off on dozens of account schedules each month. For each one she has two questions: what backs every number, and does the whole thing add up?

The output of the roll-forward skill, part of the month-end-closer plugin in Anthropic's anthropics/financial-services repository, has a part for each question. The first is the roll-forward table, which runs from an account's beginning balance through the period's activity to its ending balance. It includes a "ties to" column citing the general ledger (GL) query or the document for every line. The second is a foot check, a test of whether the lines sum to the ending balance. It gives pass or fail, along with the unexplained delta if there is one. She can read the foot check first, then follow the "ties to" column to the support for any line she questions.